**Q: I set up my report last month. I assume I'll have to confirm what's in it every time I run my report pack?**

No. In the report-pack skill from Anthropic's Small Business plugin, the `report-builder` skill checks its saved definitions first. If your pack already has a saved definition, it reruns without re-interviewing you. The confirmation applies only to a brand-new pack: `report-builder` builds the spec, and the owner confirms it once before it runs. The skill gives its reason plainly, saying that re-asking someone to describe a report they defined last month "is the fastest way to make this command feel broken."